Is there a surcharge each time Claude changes a line in a file? A volunteer who maintains a community choir's website asks this before letting Claude Sonnet 5.6 fix concert listings stored as text files.

The feature he needs is the text editor tool on the Claude API, and it has the same pricing structure as other tools used with Claude. Its usage follows the standard input and output token prices of the model that runs the request. For Claude Sonnet 5.6 those are $2 per million base input tokens and $10 per million output tokens. Choosing another model would mean paying that model's rates instead. He should also allow for the tool's additional input tokens: `text_editor_20250728` adds 974 on Claude 4.7 and later models and Claude Mythos Preview, and 745 on Claude 4.6 and earlier models.